# Agents and sessions in Claude Managed Agents

Claude Managed Agents separates an agent's definition from the runs that use it. An *agent* is a persisted, versioned configuration. A *session* is one run that references an agent and gets its own container, the workspace where the agent's tools execute.

The order of creation is fixed. A session needs the ID of an agent that exists already, so the agent comes first without exception. The configuration belongs to the agent as well: `model`, `system`, `tools`, `mcp_servers` and `skills` are all top-level fields of `POST /v1/agents`.

| Call | Purpose | How often |
|---|---|---|
| `POST /v1/agents` | Define the agent | Once, during setup |
| `POST /v1/sessions` | Start a run that references the agent | Every run |
| `POST /v1/agents/{id}` | Change the agent's config | When the config needs to change |

Because the agent persists, the SDK method `agents.create()` is setup work. An application saves the `agent_id` that comes back and loads it on each later run. Calling `agents.create()` at the top of the hot path piles up orphaned agents and adds creation latency for no gain.

Edits go through `POST /v1/agents/{id}`. When an update changes the agent, the platform creates a new version of it. A session that must be reproducible can pin one version by passing `{type: "agent", id, version}` as its `agent` value, while the string shorthand, such as `agent: "agent_abc123"`, uses the latest version.

Where the tools run is a separate choice, made on the *environment* resource. Its `config.type` takes one of two values. With `"cloud"`, the container runs on Anthropic's infrastructure. With `"self_hosted"`, tool execution moves to infrastructure that you operate.